**Q: End users never see my Managed Agents system prompt, so it seems like a harmless place for a service token. What am I missing?**

Persistence. In Claude Managed Agents, prompts and messages are stored in the session's event history, returned by `events.list()`, and included in compaction summaries. A secret placed there is durably persisted and readable via the API for the life of the session. Don't embed API keys in the system prompt, and don't put them in user messages either.

For cloud environments, check a vault `environment_variable` credential first: the agent's shell sees an opaque placeholder and the real secret is substituted at egress. Where that doesn't fit, such as self-hosted sandboxes, which don't yet support it, declare a custom tool and make the authenticated call from your own process.